A trader glancing at a colleague's one-page company summary asks where the recent share price returns went. The page was made with the equity research template of the S&P Global plugin's tear-sheet skill, in the `anthropics/financial-services` repository, and that template marks Stock Performance as "cut first". The skill judges it of low analytical value for buy-side and sell-side analysts and says to remove it before anything else when space runs out. The default length is one page, and parts are cut from the bottom of the priority list, where Stock Performance sits ninth.

When there is room, it appears as a period return table:

```
| Period | Return |
|---|---|
| 1 Month | |
| 3 Month | |
| YTD | |
| 1 Year | |
```

YTD means year to date. The template extends to two pages if the user requests more space.